A user has been chatting with a Claude API app for many turns and now asks a difficult multistep question. Expect less reasoning than the same question might have drawn early on, because thinking per request tends to fall as a conversation lengthens. This is a known tendency of adaptive thinking, the mode in which Claude chooses its own reasoning amount. The remedy is prompt steering on that late turn, asking Claude to think hard before it responds.